# Worked example: publishing a plugin that has a top-level SKILL.md

A team in a Claude Enterprise organization publishes a plugin through the Plugins API with `POST /v1/organizations/plugins`. Content scanning is on. The upload includes the manifest `.claude-plugin/plugin.json`, a top-level `SKILL.md`, and a large log file that was left in by accident.

**First attempt.** The API returns `400` with a `message` saying that the files are too repetitive. Together they unpack to more than 50 times the size of the archive that Anthropic stores for the version, a limit that Anthropic can change. The team removes the log, though shortening it enough would also work.

**Second attempt.** The connection drops and the response is lost. An upload might have been stored after a lost response, a `500`, or a `503`, so the team does not resend it blindly. It lists the organization's plugins, since reads are safe to repeat, and finds the plugin there. Validations, served-version changes, and setting an installation setting or marketplace default are also safe to repeat. On a `503`, which is usually temporary, such requests are retried with backoff up to a limit that the team sets.

**The resulting manifest.** The skill's frontmatter declares `commands`, a manifest key for plugin components, so the file adds to the manifest. `mcpServers` would have the same effect.

| Frontmatter | `plugin.json` | Result |
| --- | --- | --- |
| `commands` | Not set | Merged into the manifest |
| `hooks` | Not set | Stay with the skill |
| `version` | Set | The `plugin.json` value wins |
| `license` | Not set | Merged into the manifest |
| `description`, 620 characters | Not set | The first 500 characters are used |
| `name`, 70 characters | No `displayName` | The first 64 characters become `displayName` |